**One of our three child organizations doesn't have access to project tags. Does that rule out project reports with the parent key entirely?**

It rules them out only for requests that read that organization. With a parent organization's key, the Claude usage and cost analytics API (beta, header `analytics-usage-cost-2026-08-24`) accepts `group_by[]=claude_project_id` or a `claude_project_ids` filter (curl: `claude_project_ids[]`) when every organization that the request reads has access to project tags. If even one lacks access, you get a `400` error.

Narrow the request by listing the two organizations that do have access in `organization_ids`. The name varies by client:

- curl: `organization_ids[]`
- Java: `organizationIds`
- PHP: `organizationIDs`
- C#: `OrganizationIds`
- Go: `OrganizationIDs`

The organization that you omit from the list is left out of the report.